The Intercom plugin for Claude Code provides three core skills: Intercom Analysis, Customer 360 and Install Messenger. Each skill handles one kind of task. Intercom Analysis answers questions about support data and produces pattern reports, Customer 360 builds full customer profiles, and Install Messenger generates the code that adds the Intercom chat widget to an app.